Every Monday, Chloe, an on-call lead, copies the same request from a notes file and pastes it into Claude Code:

```text
Build a dashboard artifact of last week's deploy failures by service and keep it updated as you investigate.
```

The request produces an artifact, a live, interactive web page that Claude Code publishes from the session to a private URL on claude.ai. Chloe is tired of hunting for the note each week.

A skill fits here. An artifact prompt that gets reused in Claude Code can be turned into a skill so that it can be invoked as a command. Chloe makes her dashboard prompt into a skill and invokes that command on Mondays in place of pasting the text. Artifacts are available on Pro, Max, Ultra, Team, and Enterprise plans, in a session backed by a claude.ai account.